A permission policy is the Claude Managed Agents feature to use when web activity should be approved first. It can require approval before an agent searches with `web_search` or fetches a page with `web_fetch`. On a self-hosted Claude Managed Agents server, these two web tools are off by default and run through the inference provider once they are turned on.